Some organizations find that standalone Claude Design projects can't move to Claude because artifacts start out disabled. They have two paths: an owner enables artifacts so projects can move, or artifacts remain off and people download their projects ahead of the December 14, 2026 close. Projects that do move are retained until someone deletes them, except where a retention period covering artifacts applies. This is the position of organizations with zero data retention (ZDR) for Claude Code, since ZDR doesn't extend to artifacts.